**Questions and answers on "How legal teams can get started with Claude"**

*What is it, and who presents it?*
It is a webinar from Anthropic, available on demand, on the ways Claude supports legal work. Robert Mahari is the featured speaker; his title at Anthropic is Head of Claude for Legal.

*How much time does it take?*
The session lasts 45 minutes.

*Which kinds of legal work does it address?*
It spans contract review, research and drafting. In each of the three, the webinar shows Claude taking the first pass.

*Does Claude work from new systems in the webinar?*
No. The webinar shows Claude working from systems that legal teams use already. Word and Outlook are the examples: a reviewer goes through counterparty paper with tracked changes in Word and then drafts the reply in Outlook.

*Is there something ready to try?*
Yes. The webinar presents ready-made legal artifacts, which are interactive tools each built for a specific task, such as a citation check or playbook review.

*Are a team's own documents needed to begin with an artifact?*
They are not needed for the first step, because an artifact includes a built-in example to try. Adding one's own documents comes next, along with sharing the artifact with colleagues.